"Just flip it on and we'll adjust later" is the instruction a developer receives about extra safeguards for a hotel chain's staff scheduling helper, which runs on Claude Platform. She expects a single switch.

What she is turning on is Enterprise Frontier Safeguards (EFS), which is in beta. It is set up in the Claude Console, and the work has five parts:

1. Get access.
2. Add cloud resources, meaning storage buckets and encryption keys.
3. Turn on EFS for a workspace.
4. Optionally, set a policy for new workspaces.
5. Check the setup.

Adjusting later doesn't work for every choice, so planning comes before part one. Attaching a customer-managed key is permanent, for example, and an organization can't remove its own access without contacting its Anthropic account team. She should decide which workspaces use EFS and review the irreversible steps first.